**Crawl-delay and Anthropic's crawling pace**

Crawl-delay is a non-standard extension to robots.txt that site owners can use to limit crawling activity, and Anthropic respects it where appropriate. This is one part of Anthropic's principle that its crawling should not be intrusive or disruptive. The other part is being thoughtful about how quickly its bots (ClaudeBot, Claude-User and Claude-SearchBot) crawl the same domains.